claude.com's August 2026 monday.com article gives an end-to-end example of a marketing campaign run inside a single monday board item. A Strategist Agent built with monday Agents turns the team's input into a structured brief. A Landing Page Builder, running on Claude Managed Agents in the company's own environment, generates a new variant of an existing landing page. A Brand Reviewer, also a Claude Managed Agent, checks the page against brand guidelines and legal standards and flags anything needing human attention. The marketing manager then decides to publish or refine.